**What does my MCP App actually get back after asking Claude for fullscreen?**

That depends on whether Claude grants the request. A view is one rendered instance of your MCP App's UI, and it asks for a larger area by calling `requestDisplayMode` from the MCP Apps SDK with `fullscreen`.

- **Granted:** the returned `mode` is `fullscreen`, and the view moves. Afterwards it receives host context changes that carry the new `displayMode` and the new size.
- **Refused:** the returned `mode` is the mode the view already had, for example `inline` for a view in the conversation. The view doesn't move.

Both outcomes resolve the call, so the value of `mode` is what tells you which one happened.